"Are people keeping the changes it proposes, or throwing them out?" asks a staff engineer at a fleet-telematics company. Her homemade answer, counting lines in git diffs, can't see a change that a developer declined, and it reveals nothing about spending.

The Claude Code Analytics API, part of Anthropic's Admin API, reports three groups of figures that cover her question:

- **Developer productivity:** sessions, lines of code added and removed, commits, and pull requests created using Claude Code.
- **Tool usage:** acceptance and rejection rates for the Claude Code tools Edit, MultiEdit, Write and NotebookEdit.
- **Cost:** estimated costs and token usage broken down by Claude model.

She requests `/v1/organizations/usage_report/claude_code` with Admin API credentials and a date in `starting_at`, and receives that day's aggregated metrics. The cost figures are estimates.